Germline mode in nf-core/sarek 3.7.1 calls variants from a single sample. The sarek reference in Anthropic's Bio-Research plugin gives this command for it:

```bash
nextflow run nf-core/sarek -r 3.7.1 -profile docker \
    --input samplesheet.csv --outdir results --genome GRCh38 \
    --tools haplotypecaller,snpeff
```

The run uses the Docker profile, reads `samplesheet.csv`, writes to `results` and sets the genome to GRCh38. Its two tools are `haplotypecaller`, which is GATK HaplotypeCaller, and `snpeff`, which adds functional annotation.